Upgrading the model, meaning moving to a newer Claude version, is a cost lever with neutral latency. Across the upgrades Anthropic measured, it cost up to 40% less on typical workloads and up to 87% less per solved task on a coding benchmark. SWE-bench Pro and Terminal-Bench 3 showed no quality loss. The saving is not guaranteed: two upgrades cost more in some tests, and Claude Fable 5.2 scored lower on one research benchmark.